Patients at a veterinary clinic are booked through a scheduling bot, and its developer once gave Claude a small custom tool called `wait` that pauses until a room frees up. After adding support for slow lab orders that report back later, every Messages API request fails before Claude is called.

The slow orders use async tools, which need the platform's wait tool in `tools`. That tool's name is always `wait`, so it collides with the custom one, and the API returns a 400 `invalid_request_error` containing `Tool names must be unique`. The error appears whenever two entries in `tools` share a name.

Because the wait tool can't take another name, the custom tool has to change. The developer renames it to something like `hold_for_room` in `tools`, then renames its earlier calls in `messages` as well, so that saved conversations match the new definition.